Effective tool integration and strong code suggestions were the qualities that engineers at the financial operations company Ramp valued most in their AI coding assistant, feeling that these distinguished it from other AI models. They had compared multiple AI coding assistants before settling on one. As Anthropic's customer story recounts, the assistant that came out of that evaluation was Claude Code.